**What Code Simplifier works on**

Code Simplifier, an autonomous code-refining agent offered as a plugin in the Claude plugin marketplace, directs its attention to sections of code that were recently modified. According to the marketplace listing, the improvements it makes in those sections are targeted and leave the original functionality and behavior in place. The listing also says the agent "works proactively on your recently modified code," meaning that it takes up fresh changes on its own initiative.